**Q: I'm trying to install the Zoom RTMS SDK on my Intel MacBook and the installation keeps failing. Which machines does it actually run on?**

According to the RTMS troubleshooting guide in the partner-built Zoom plugin (in Anthropic's knowledge-work-plugins repository), the SDK currently supports two platforms: darwin-arm64, meaning Apple Silicon, and linux-x64. Three are listed as not yet supported: Windows, darwin-x64 and linux-arm64. Your Intel Mac is darwin-x64, and the guide names failed SDK installation as the symptom of an unsupported platform.

The workaround it gives for those platforms is to skip the SDK and use a manual WebSocket implementation to connect to RTMS.